# Briefing: the Sentry credential in the autofix quickstart

**Background.** In the Sentry autofix quickstart of anthropics/claude-quickstarts, Managed Agents sessions reach the Sentry MCP server at `https://mcp.sentry.dev/mcp` with an `mcp_oauth` credential. The command `npm run sentry-login` stores that credential in a vault, and each session attaches it through `vault_ids`. Three points from the project's CLAUDE.md govern it.

**The URL must match in three places.** The Managed Agents platform pairs credentials with MCP servers by URL. These values therefore have to be one identical string:

- `mcp_servers[].url` in `agent.yaml`
- `SENTRY_MCP_URL` in `src/fixer.ts`, which `src/sentry-login.ts` imports
- the URL that `agents/setup.sh` greps for

**The scopes are deliberately narrow.** `SCOPES` in `src/sentry-login.ts` covers less than the server advertises. If the token reports more scopes than that, the script refuses it. The tool allow-list in `agent.yaml` also restricts the agent, but it can drift in the Console, so it is not left as the only bound on what the credential can do.

**A lapsed grant can be reported early.** A refresh fails when the grant was revoked or the Sentry session behind it lapsed, and the symptom is `mcp_authentication_failed_error` after fixes that used to work. As an optional extension, the quickstart suggests registering a webhook for `vault_credential.refresh_failed`. The failed refresh then reaches a person before the session for the next issue fails on it. Running `npm run sentry-login` again is the remedy for a failed refresh.